Run after the agent has replied, `ant beta:sessions:events list` can print a Claude Managed Agents conversation as plain text, the user's message first and the agent's reply second. This `ant` CLI invocation shows only the text of each message's first content block:

```bash
ant beta:sessions:events list \
  --session-id session_01JZCh78XvmxJjiXVy3oSi7K \
  --type user.message \
  --type agent.message \
  --transform 'content.0.text' \
  --raw-output \
  --format auto
```

Each `--type` adds an event type to list, `--raw-output` drops the quotes, and `--format auto` overrides the interactive explorer.